# Worked Example: From Five Years of Cash Flow to a Price Per Share

The initiating-coverage skill, part of the equity-research plugin in Anthropic's financial-services GitHub repository, includes a Task 3 (Valuation Analysis) workflow. Its discounted cash flow (DCF) steps turn forecasts into a share price. The figures below are the workflow's own illustration, which uses a weighted average cost of capital (WACC) of 10.8% and a terminal value of $6,175M.

First, each forecast year's unlevered free cash flow (FCF) is multiplied by its discount factor, and the five results are added:

```
PV of Projected FCF = Σ [FCFt / (1 + WACC)^t] for t = 1 to 5
```

In the illustration, the 2025 cash flow of $250M at a factor of 0.9026 is worth $226M, and the 2029 cash flow of $500M at 0.5988 is worth $299M. All five years total $1,372M.

Second, the terminal value is divided by (1 + WACC)^5, the same factor as the final forecast year: $6,175M × 0.5988 = $3,697M. Enterprise value is the sum of the two present values, $1,372M + $3,697M = $5,069M.

Third, a bridge converts enterprise value to equity value:

```
Enterprise Value                 $5,069M
- Net Debt (Debt - Cash)         ($450M)
+ Non-operating Assets           $0M
- Minority Interest              $0M
- Preferred Stock                $0M
= Equity Value                   $4,619M
```

Last, equity value is divided by diluted shares outstanding. With 100M shares, the price is $46.19. Measured against a current stock price of $42.00, the implied upside is 10.0%. The repository describes output of this kind as draft work product for review by a qualified professional, not investment advice.